The Claude Agent SDK took AirOps from initial prototype to production in weeks. AirOps CEO Alex Halliday compared it with what came before: "Previous orchestration frameworks were brittle. Setup decisions sometimes required full refactors, and testing different configurations took enormous effort." With the SDK, he said, "Time to quality went from 60 hours to 5 hours." He added that the team had spent a lot of time rerouting LLM calls, updating schemas and dealing with orchestration configurations, and now focuses on output quality and the human-to-agent experience.